**Briefing: the Subtotal: For Shoppers plugin**

**What it is.** Subtotal: For Shoppers appears among the plugins in the Claude marketplace. Its listing summarizes it this way: "Link your retail accounts, ask about your own purchases at Walmart, Target, Amazon and more, and choose which brands receive them." In practice, the plugin gives Claude a connection to the purchase history in retail accounts that a shopper has linked through Subtotal, and it gives the shopper control over which brands get those purchases.

**Tools.** The plugin provides six tools:

- `disconnect_account`
- `disconnect_brand_access`
- `get_purchases`
- `link_retailer_account`
- `list_accounts`
- `list_retailers`

**Visibility into sharing.** A user can view the retail accounts they have linked and, account by account, the brands that receive purchases from them. A shopper with both a Walmart account and a Target account linked could therefore check each one's receiving brands.

**Limits on the data shown.** An account does not always display every purchase. When a brand linked the account under the user's email, the purchases visible are limited to those that this brand received. Separately, any item marked sensitive is never included.

**Points to remember.** The history in question is the shopper's own, the accounts are linked through Subtotal, and the named retailers (Walmart, Target and Amazon) are examples of a longer list.